**Someone on my team said to "put the user in baggage" for our Claude traces. What does that mean?**

Baggage is an OpenTelemetry concept: key-value pairs that travel in an HTTP request's W3C `baggage` header. The Claude API looks for the key `user.id` there. When a request carries it, the API sets the `user.id` attribute on the spans it produces for that request, which ties them to one of your end users.

Choose an opaque value, something like `"4f2a"`. To protect user privacy, the API throws away a `user.id` that has an email address in it. One group of customers never gets the attribute: if your organization has a HIPAA or FERPA data-handling restriction with Anthropic, the API doesn't set `user.id` at all.